An engineer planning a code review bot wants companies to cover the bot's Claude usage from their own Anthropic accounts. She needs to know what to set up first and how stable the foundation is before she promises a launch date.

The feature that fits is Linked billing, which is part of Claude Platform OAuth. Because of that, it runs through an OAuth app that she registers for the bot, and customers link their Claude organizations to that app.

Her schedule should allow for its status. Claude Platform OAuth is a Beta Service, meaning prerelease software provided under her agreement with Anthropic, such as the Commercial Terms of Service, and the Service Specific Terms. Endpoints, parameters, and behavior may change while the beta lasts, and the service might not be suitable for production use.